**Environment variable credentials in a Managed Agents vault**

An environment variable credential in Claude Managed Agents (beta) keeps its secret outside the sandbox and shows code a placeholder. Three things limit the credential:

1. the hosts that the credential allows
2. its injection location
3. the environment's allowed hosts

The permissions of the underlying key are a separate matter and must be limited at the service that issued it.